A new engineer inherits a team's graph databases with no handover notes. She does not know how many exist, whether a missing one was deleted, how to log in, or where and at what size a replacement could be built.

Ultipa's Model Context Protocol (MCP) server, listed in the Claude marketplace, has lookup tools for these questions. `list_instances` shows the databases (instances) that exist, and `list_deleted_instances` shows the ones that were removed, which addresses the missing database. `get_instance` retrieves a single instance, and `get_instance_credentials` retrieves its credentials. For planning a replacement, `list_regions` gives the regions and `list_instance_sizes` gives the sizes. Finally, `get_latest_version` returns the latest version. She can put each question to Claude in plain language, since the Ultipa listing describes working through natural language.